A print shop's desktop utility, built in Go, asks Claude to proofread wedding invitations. On the developer's machine the API key sits in an environment variable, but at the front counter the program reads it from a settings screen. The developer needs both setups to work.

The Anthropic Go SDK handles each case. Called with no arguments, `anthropic.NewClient()` falls back to `os.LookupEnv("ANTHROPIC_API_KEY")`, which suits the development machine. When the program already holds the key as a string, it imports the `option` package and hands the key to the constructor through `option.WithAPIKey`:

```go
import (
	"github.com/anthropics/anthropic-sdk-go/v2"
	"github.com/anthropics/anthropic-sdk-go/v2/option"
)

// Key taken from ANTHROPIC_API_KEY
client := anthropic.NewClient()

// Key supplied in code
client = anthropic.NewClient(
	option.WithAPIKey("my-anthropic-api-key"),
)
```

At the counter, the value from the settings screen replaces the placeholder string.